**For our runbook I want the exact wording of the Compliance API's busy-transcript error. Can my code regex on that sentence too?**

The message currently reads:

```text
Too many large session transcripts are being read at once. This is not a limit on your organization. Retry this request after the number of seconds in the retry-after header.
```

Copying it into a runbook is fine, but keep it out of your branching logic, because the text might be reworded. The status (429) and type (`rate_limit_error`) won't single it out either, since real rate-limit responses share both. Test the error code in `error.details.error_code` instead. In Python, with `body` holding the parsed JSON response:

```python
details = body["error"].get("details") or {}
server_busy = details.get("error_code") == "transcript_read_server_busy"
```

Only the local session messages endpoint returns this error.